A freelance developer is writing a small wrapper that adjusts trace-export settings for customers on different clouds. To avoid repeating herself, she wants to know which parts of the request can be written once and reused everywhere.

For Update a Telemetry Destination, the beta Claude API operation that changes an organization's OTLP/HTTP endpoint for OpenTelemetry spans, two headers are common. The curl requests for Claude Platform on AWS, for Google Cloud (Anthropic managed) and for the direct Claude API all send a JSON body with these lines:

```bash
-H 'Content-Type: application/json' \
-H 'anthropic-version: 2026-10-21'
```

She keeps that pair in the shared part of her wrapper, along with the code that builds the body, which must hold at least one field. The base URL and authentication stay per platform: SigV4 signing on AWS, a `gcloud` access token on Google Cloud and an API key on `api.anthropic.com`.